**Retrieval Augmented Generation with Claude: what it is for**

Claude performs well across a wide range of tasks, but a question that depends on one company's particular business context can be hard for it. Retrieval Augmented Generation, abbreviated RAG, addresses that gap. In a RAG application, Claude draws on material that the organization already holds, such as an internal knowledge base or a set of customer support documents. With that material available, Claude's ability to answer domain-specific questions improves significantly.

Enterprises have been building RAG applications to improve many workflows. Anthropic's Claude Cookbook guide on the subject, published on July 2, 2024, names customer support, question answering over internal company documents, and financial and legal analysis as examples, and notes that there are many more.

That guide, titled "Retrieval augmented generation", demonstrates how to build a RAG system with Claude and then optimize it. It needs a body of text to retrieve from, and the example knowledge base it uses is the Claude Documentation.

After a setup step, the material proceeds in three levels, with an evaluation stage placed between the first and the second:

1. Level 1 covers Basic RAG.
2. An evaluation system is built next.
3. Level 2 covers Summary Indexing.
4. Level 3 covers Summary Indexing and Re-Ranking together.

Because the evaluation system comes directly after Level 1, it is already in place when the reader reaches the two more advanced levels.